Three version numbers, 5.2, 5.5 and 5.6, appear among the latest Claude models that Anthropic's Claude Platform migration guides cover, so no single number identifies all of them. Version 5.6 belongs to Claude Opus 5.6 and Claude Sonnet 5.6. The number 5.5 goes with Claude Haiku 5.5. The two models numbered 5.2 are Claude Fable 5.2 and Claude Mythos 5.2.